# Troubleshooting: the IdP rejects Workforce Identity sign-in in Claude Desktop on 3P

**Applies to:** Claude Desktop on 3P with Google Cloud's Agent Platform (formerly Vertex AI), using in-app Workforce Identity sign-in in the system browser, where users authenticate with your identity provider (IdP).

**Background:** The sign-in redirect lands on `http://127.0.0.1:<port>/callback`, and the operating system picks `<port>` afresh on each sign-in unless you fix it. The native OAuth client registered in your IdP has to agree with that address. Its settings on the app side live in the managed-configuration key `inferenceVertexWorkforceOidc`.

**Check 1: Is the client public?** The app sends no client secret in this flow. Register the client as public, meaning no client authentication, with PKCE required.

**Check 2: Does the IdP match ports exactly?** Okta and PingFederate require an exact registered redirect URI, which a changing port cannot satisfy. Set the `redirectPort` field of `inferenceVertexWorkforceOidc` to a fixed port, then register precisely the URI that results:

```
http://127.0.0.1:53180/callback
```

An IdP that permits loopback redirects on any port, the RFC 8252 native-app pattern, needs no fixed port. Microsoft Entra ID supports this under the **Mobile and desktop applications** platform. Leave `redirectPort` unset and register:

```
http://127.0.0.1/callback
```

**Check 3: Did someone register `localhost`?** The app uses `127.0.0.1` by default, and most IdPs do not treat the two hosts as interchangeable. Change the registration to `127.0.0.1`. The exception is an IdP that accepts only `localhost` in a registered redirect URI. In that case, set the `redirectHost` field of `inferenceVertexWorkforceOidc` to `localhost` and register `http://localhost/callback`, or `http://localhost:<port>/callback` if you also set `redirectPort`.